**Typing a request versus supplying content**

Supplying content differs from typing a request. A customer who provides material for Claude to process, selects an option or clicks a button, while you alone author what Claude is told to do, works with limited instructions, provided that your product enforces the limit. A customer who can type personal requests has open-ended instructions, even with your system prompt in place. Telling these apart answers the first of two questions used on Claude Platform to decide whether an offering is promptable. The second question concerns output.